**Computer use requests that fail with a 400 error after migration**

An agent that uses computer use can start receiving 400 errors once its model changes to Claude Fable 5.2 or Claude Mythos 5.2. Look at the type declared in `tools`: these two models reject the older tool everywhere but Amazon Bedrock, which still accepts it. The repair has two parts, a new declaration and an agent loop revised to handle the toolset. The type changes as follows:

```text
Before: computer_20251124
After:  computer_toolset_20260801
```

The toolset named `computer_toolset_20260801` is how both models support computer use on the other platforms.